Picture a long agent task on Claude Platform on AWS that receives no user events after 09:00. Its Claude Managed Agents session can keep working by itself until 15:00, and it cannot go further until it is reauthenticated. An application that plans such unattended runs needs a way to send the session a user-role event, and any event with that role is enough. This requirement, a difference from first-party Claude Managed Agents, is called autonomous-session reauthentication and applies after 6 hours.